**Q: My Component View join keeps failing. I'm passing `password` in all lowercase. That's the right spelling, isn't it?**

Yes. In Component View, the embeddable option of the Zoom Meeting SDK for Web, the join field is `password`, not `passWord` with a capital W:

```ts
await client.join({
  signature,
  sdkKey,
  meetingNumber,
  userName,
  password,
});
```

For join errors, the `zoom-meeting-sdk-web` skill in the partner-built Zoom plugin advises checking two things: signature generation and the password spelling (`passWord` vs `password`). Your spelling matches what Component View expects, so the remaining item on that advice is how your Meeting SDK signature is being generated.